To add, report, update or close a case deadline and receive malpractice-aware warnings, a law school clinic runs `/legal-clinic:deadlines`, the Clinic Deadline Tracker. A status write-up aimed at the client, the professor or a court-ready version comes from `/legal-clinic:status`, the Case Status Summarizer. Appointment confirmations, document requests, updates and similar routine letters are drafted by `/legal-clinic:client-letter`, the Client Letter Drafter. Anthropic publishes all three in the `legal-clinic` plugin of its Claude for Legal repository, where a lawyer remains responsible for reviewing anything that is sent.